An architecture firm is clearing out old logins that Claude used from Slack for a retired project tool. The developer's cleanup script is meant to remove everything in the list, but one entry is marked `"read_only": true`.

That entry needs a person. These logins are credentials in a Claude Tag Bundle, which stores secrets for outside services. The Claude Tag API (beta, Claude Enterprise only) can't delete a read-only credential, such as one of a type the API can't add. It has to be deleted in claude.ai. Every other credential can be deleted through the API by sending its ID. The script can check `read_only` on each entry (`readOnly` in Java and PHP, `ReadOnly` in C# and Go), delete those where it isn't `true`, and report the rest for removal in claude.ai.